**Are MCP tunnels only for Claude Managed Agents? Our app talks to the Messages API.**

They work with both. An MCP tunnel (in research preview on Claude Platform) routes traffic to MCP servers running in your private network, and those tunneled servers can be reached in two ways. You can add one to an agent while creating a Claude Managed Agents session, or you can call the same servers from the Messages API.

Get the tunnel stack running inside your network first, since nothing flows through the tunnel until that stack has dialed in with the tunnel token. For the Managed Agents route, the Claude Console's Sessions page has a **Create session** dialog box where the server is added.